**Q: My Zoom OAuth call returns 4724 with the unhelpful text "Exception error message." My guess is that it's about the JWT I'm sending. Is that right?**

Your guess is right. The Zoom plugin, a partner-built Claude plugin for planning, building and debugging Zoom integrations, explains in its OAuth error reference that 4724 means an invalid JWT (JSON Web Token) was passed in the header.

Two checks are recommended. Verify that the JWT is correctly signed, and verify that the token actually passed in the header is valid. Although the wording looks generic, 4724 has this specific cause. The catch-all for unexpected errors is one form of 4700, which arrives with an exception message and should be reported to Zoom.